**Q: Where does the claude-for-legal law-student plugin save my answers after the setup interview, and what shapes the file?**

A: The cold-start-interview skill writes your completed practice profile to this config path, creating parent directories as needed:

```
~/.claude/plugins/config/claude-for-legal/law-student/CLAUDE.md
```

Two sections are explicitly required in it: `## Who's using this` and `## Available integrations`. For the overall layout, the skill uses a template as its section scaffold, and that template is a separate file:

```
${CLAUDE_PLUGIN_ROOT}/CLAUDE.md
```

Both files are named `CLAUDE.md`, so keep them apart: the one at `${CLAUDE_PLUGIN_ROOT}` supplies the structure, while the one at the config path holds what you told the interview.